The on-call rotation at a ticket-resale marketplace learned from a colleague's chat message that the company's own encryption key was being refused. The team wants a page to open when that starts and to close when it ends.

Organization webhooks, which were in beta, gained two event types for this on November 16, 2026:

- `external_key.failed`, sent when the customer's key management service keeps refusing a customer-managed encryption key.
- `external_key.recovered`, sent when the key works again.

The pair maps onto an incident's life. The marketplace's webhook handler opens a page when `external_key.failed` arrives, pointing the engineer at the key management service, and resolves the page when `external_key.recovered` arrives. The failure event describes a service that keeps refusing the key, so the alert text should say so.